**An unreadable environments list during `/remote-env` or cloud session creation**

Running `/remote-env` or creating a cloud session from the Claude Code CLI are two of the actions that fetch your list of cloud environments. The server can answer HTTP 200 and still give Claude Code nothing it can read: no body, a non-JSON body, or no usable list. Versions earlier than v2.1.236 surfaced that as a raw JavaScript TypeError. Later ones say `The cloud environments service returned an empty response (HTTP 200 with no body)` for the missing body, and `returned a response in an unexpected format` for the other two cases.